`success` and `error` are the callback parameters shared by `ZoomMtg.init()` and `ZoomMtg.join()` in the Zoom Meeting SDK Web Client View, whose API style is callback-based. Both are functions. On `init()`, `success` runs after a successful initialization and `error` runs when initialization fails; on `join()`, they run after a successful or failed join. The Zoom plugin's `zoom-meeting-sdk-web-client-view` skill documents them for both calls.

```javascript
ZoomMtg.init({
  leaveUrl: '/meeting-ended',
  success: () => {
    console.log('SDK initialized');
  },
  error: (err) => console.error('Init failed:', err)
});
```